**JSON Schema**

JSON Schema is a widely used data validation specification that has been around for years. It is not specific to AI or to tool calling. In Claude tool use, where Claude calls functions that a developer provides, JSON Schema is the format that defines a tool's arguments inside the `input_schema` field. The AI community adopted it because it is a convenient way to describe function parameters and validate data.